To say which connector to unblock, use the ID of its listing in the connector directory, a string that begins with `mcpd_`. The value can be read from `directory_connector.id` on a Connector Request or on a Connector Request Block, because it is the same ID in both places. It goes in the URL as the `directory_connector_id` path parameter of Delete Connector Request Block: `DELETE /v1/organizations/connector_request_blocks/{directory_connector_id}`. This Claude API method is part of the Connectors API, a beta for Claude Enterprise organizations without HIPAA readiness enabled.